**`disableNonessentialTelemetry`**

`disableNonessentialTelemetry`, set to `true` in the managed configuration of Claude Desktop on third-party (3P), turns off product analytics sent to Anthropic. That category covers feature adoption, session counts, UI interactions, the answer to the question for a new user, and Claude Code usage telemetry. The Claude Code portion includes names, for example those of skills and plugins. Prompt and response content isn't included. The key doesn't apply where every session runs on a server and none on the device, since the app then sends no product analytics.